A nightly job that archives unused workspaces through Anthropic's Admin API has no person present, and an interactive login is the wrong approach for it. It should authenticate through workload identity federation instead. The setup begins with a manual step: someone opens the Claude Console and creates the one rule that must come from a human. That rule is a federation rule whose `oauth_scope` is `org:admin`, aimed at a service account with `organization_role` equal to `admin`.